Sending a request from a Claude sandbox whose network access is restricted can get it refused by the beta Claude Tag API, which serves Claude Enterprise organizations. The remedy is to issue the call from somewhere outside that sandbox. This refusal has status `403` and no error code. By contrast, a `403` that includes a code points to the key's type, its scopes, or a change that the organization isn't able to make.